To help protect other people, a Claude user who comes across something suspicious can pass it on to the security company whose threat intelligence the check relied on. Reporting suspicious indicators back in this way is a feature of the Malwarebytes plugin in the Claude marketplace, which sends those reports to Malwarebytes itself.